Determinism and citation are the first two of five scrutiny gates that a proposed deterministic detector faces in the fraud-detection skill of Anthropic's anthropics/healthcare repository. Determinism means that the pattern is expressible as a SQL predicate over the corpus and reference tables, with no LLM needed for it to fire. Citation means that the proposal names a public rule or table to which the finding traces, such as NCCI, CFR, state policy or a fee schedule.